**Q: We've got a Claude-based prototype that works nicely, and my manager wants a checklist before we ship. What should a reliable deployment cover?**

An evaluation answer in the Claude Cookbook "Retrieval augmented generation" guide (July 2, 2024) lists seven points for a reliable deployment:

1. Implement retry logic for error handling.
2. Conduct thorough staging and testing.
3. Run load testing.
4. Set up error handling and logging.
5. Roll out gradually.
6. Provide documentation and training.
7. Put monitoring and alerting in place.

In that evaluation, the reference answer and the answer generated by the RAG pipeline both emphasized all seven items. The judge model, Claude 3.5 Sonnet, found no contradictions between them and marked the generated answer correct.